**Troubleshooting: a Compliance API settings update seems to show no change**

*Symptom.* The activity feed at `GET /v1/compliance/activities` returns a `ClaudeOrganizationSettingsUpdated` activity, but an entry in its `updates` array has matching numbers in `previous_value` and `current_value`, or has nothing earlier to compare with.

*If the type is `claude_desktop_allowed_folders_changed` and the counts match.* This type records edits to the Claude Desktop folder lists behind "Allow only the folders on the list". Equal folder counts are expected for some real edits, such as swapping one folder for another or making a folder read-only.

*If that same type has a null `previous_value`.* There are three possible causes: no folder lists had been saved before, the earlier lists could not be read, or another save of the lists happened at the same time. With an unreadable list or a simultaneous save, the entry may record no real change, so a null alone does not prove that the lists were edited.

*If the type is `claude_computer_use_denied_apps_changed` or `claude_computer_use_allowed_apps_changed`.* These cover the organization's denied and allowed app lists for computer use. Both report just the number of app IDs on the list, and one app can have several IDs. They never include the IDs themselves or say what was added or removed, so the number can stay the same across a change.

*If the app list in force changed but neither list did.* Look for `claude_computer_use_app_list_mode`, which records the choice of which app list applies to computer use for the organization. Changing that choice keeps both lists. Its values are `"allowed_apps"`, `"denied_apps"` and `"unspecified"`. The `current_value` is always set, and a null `previous_value` means that no choice had been saved or that it could not be read.